**Q: Batch API types in the Claude C# SDK: which namespace? I guessed by analogy with the Files API and got nowhere.**

The namespace is `Anthropic.Models.Messages.Batches`. In Anthropic's official C# SDK for the Claude API, the Batch API types are nested under `Messages`, whereas the Files API types sit directly under `Models` in `Anthropic.Models.Files`. That difference is why the analogy fails.

```csharp
using Anthropic.Models.Messages.Batches;
```

Treat it as a namespace of its own. Its parent, `Anthropic.Models.Messages`, holds the non-beta request and response types such as `MessageCreateParams` and `TextBlock`, and the batch types need the longer `using` directive shown above.